**Telling two revoke failures apart**

A client whose attempt to revoke a Claude API key fails may need to know whether the code was `api_key_requester_unconfirmed` or `sandbox_egress_restricted`. The two share HTTP status 403, so the client has to look inside the response body. For the beta Revoke API Key endpoint, `POST /v1/organizations/api_keys/{api_key_id}/revoke`, the nested field that holds the code is `error.details.error_code`.